**Two mechanisms for Claude Opus 5.5 fast mode in self-hosted Claude Managed Agents**

Depending on the server's inference provider (`inference.provider`), fast mode is either a field on the agent or a model in its own right.

**As a field.** An agent sets `speed` (`Speed` in C# and Go) to `"fast"`. Two conditions must both hold, or the field should be left out. The server has to accept fast mode for the model, or saving the agent fails with `fast speed not supported for model`. The provider has to serve the model in fast mode, or the agent saves but its turns can fail.

On `anthropic`, or on a model gateway in the `anthropic-messages` format, the server accepts fast mode for Claude Opus 5.5 by default, along with Claude Fable 5.2 and Claude Opus 5. Claude Opus 4.6 takes the setting and runs at standard speed, and Claude Opus 4.8 is refused, matching the Claude API. On `bedrock` or a gateway in another format, fast mode starts off. Setting `fast_supported` to `true` in the model's entry turns it on, which is correct only if the provider serves fast mode for that model.

**As a model.** Microsoft Foundry (`foundry`) offers `claude-opus-5-5-fast`. Every request to it runs in fast mode and costs more than the standard price. Deploy it in Foundry under that name, add its ID to the server's settings file, and apply the change:

```yaml
models:
  settings:
    claude-opus-5-5-fast: {}
```

Each agent then uses `claude-opus-5-5-fast` as its model and omits `speed`. Carrying the first mechanism over is harmful: with `fast_supported` set on Foundry's standard `claude-opus-5-5` model, every turn fails for agents that request fast mode.

**Neither.** Fast mode is not available with `vertex`.